Projects that an organization's retention policy deletes disappear without a matching deletion event in the Activity Feed of the Claude Compliance API. Reconciliation code that explains project 404s by searching for deletion events will find nothing for these projects. The activity that goes unrecorded in this case is `claude_project_deleted`.